"Linked cloud account" is Claude Platform's term for a cloud account that your organization has proved it administers. Three kinds of account qualify: an AWS account, a Google Cloud project, and an Azure subscription. Once that proof is in place, the Anthropic programs your organization is approved for can apply to Claude usage there. One such program is the Cyber Verification Program, which gives approved organizations more access. Without the link, Anthropic can't tell that the account calling Claude is yours.